**Q: What happens if two artifacts end up with the same Operations Command Center title? Does the morning pulse stop and ask me?**

It doesn't stop, because the publish step of the morning-plant-pulse skill asks no questions, like the rest of the unattended run. In this Claude for Manufacturing skill, each site's dashboard carries the exact title "<Site>: Operations Command Center". Where two artifacts carry that title, the run uses the one at the stored URL, which is kept on the `## Dashboards` line of the Open work page. Failing that, it uses the most recently updated of the two. It names both artifacts, so the duplicate is visible to whoever reads the result.